**Q: I ran token counting on a Claude request that includes the advisor tool, and the number looks far too small for the whole job. Doesn't it include the advisor?**

It doesn't. For a request with the beta advisor tool (`advisor_20260301`), where a faster executor model consults a stronger advisor model, token counting gives you just the input tokens of the executor's first iteration. The advisor's tokens and later executor iterations are left out.

To get a rough figure for the advisor, count again using the same messages, but set `model` to the advisor model, for example `claude-opus-5-6`. The call is `client.beta.messages.count_tokens()` in the Python SDK, `client.beta.messages.countTokens()` in TypeScript, `ant beta:messages count-tokens` in the CLI, or `POST /v1/messages/count_tokens` over HTTP. Treat the result as an approximation.